**Minutes: architecture review of Claude session logging options**

*Illustrative meeting at a Claude Enterprise organization that uses Cowork and Claude Code. Options reviewed: the Compliance API session endpoints (local sessions on users' machines, remote sessions in the cloud) and OpenTelemetry logging.*

**1. Operations.** The platform lead noted that the Compliance API is pull-based. The team would query and export over HTTPS from Anthropic-hosted infrastructure, using the existing Compliance Access Key. OpenTelemetry is push-based: an admin sets an OTLP endpoint and content-capture settings, and the team runs both collector and storage.

**2. Tool detail.** A developer asked which option shows long tool calls. Local and remote transcripts cut each tool input at 10,000 bytes by default, and each text entry of a tool result at the same size. Up to about 1 MiB is available on request. OpenTelemetry gives truncated summaries of inputs and result metadata such as size and success. Claude Code alone adds an optional, size-capped setting that captures result content.

**3. Usage dashboards.** The dashboard owner wants token usage, cost, and terminal type. Session data from the Compliance API has none of these. OpenTelemetry has all three, plus workspace paths. The Claude Enterprise Analytics API is an alternative for token usage and cost.

**4. Retention.** Local sessions stay with Anthropic for 6 years by default, or for the organization's custom conversation retention period if a finite one is set; HIPAA readiness makes it 30 days. Remote sessions, also held by Anthropic, have no default period. The team's own policies would govern OpenTelemetry data.

**Decision.** Read conversation content from the Compliance API, and run OpenTelemetry for host metadata.